**I'm new to the Drata plugin for Claude. I've seen it can list evidence and vendors, but I assumed that was all it could list. Is there more?**

There is more. Besides its evidence and vendor list tools, the Drata plugin in the Claude marketplace includes seven other list tools:

- `Drata_listDevices`
- `Drata_listPersonnel`
- `Drata_listPersonnelGroups`
- `Drata_listPolicies`
- `Drata_listRequirements`
- `Drata_listRiskRegisters`
- `Drata_listWorkspaces`

By name, these cover devices, personnel, personnel groups, policies, requirements, risk registers and workspaces in the Drata platform. Personnel gets two separate tools, one for personnel and one for personnel groups. Adding the two evidence list tools and the three vendor list tools brings the plugin's total to twelve list tools out of 24.